**If I add the Epiq Discover tools to Claude, does Claude get to see everything on the platform, including projects I can't open myself?**

No. Every call made through the Epiq Discover tools in the Claude marketplace runs as the authenticated user, and the results are scoped to that user's permissions. The rule covers all of the calls to the eDiscovery platform, so it applies to `list_projects`, `browse_files` and `get_document` alike. What Claude receives depends on who is signed in: two people with different permissions on Epiq Discover can make the same request and each get results limited to their own access.